The Delete Code Artifact endpoint of Anthropic's Compliance API, `DELETE /v1/compliance/apps/code/artifacts/{artifact_id}`, uses a 200 response to signal that the deletion is initiated and the Artifact is claimed. Removal of the content completes asynchronously. The deletion itself is permanent, covers the Code Artifact and all its versions, and cannot be undone.